**Q: Porting a Claude Agent SDK script from Python to TypeScript. Same option names?**

The names differ in casing. The Python SDK uses snake_case fields on `ClaudeAgentOptions`, and the TypeScript SDK uses camelCase fields on the `options` object passed to `query`.

| Purpose | Python | TypeScript |
| - | - | - |
| Pre-approved tools | `allowed_tools` | `allowedTools` |
| Permission mode | `permission_mode` | `permissionMode` |
| Custom system prompt | `system_prompt` | `systemPrompt` |

Values such as the tool names `"Read"` and `"Glob"` and the mode `"acceptEdits"`, which auto-approves file edits, are written identically in both languages. So Python's `ClaudeAgentOptions(allowed_tools=["Read", "Glob"], permission_mode="acceptEdits")` becomes this in TypeScript:

```typescript
options: {
  allowedTools: ["Read", "Glob"],
  permissionMode: "acceptEdits"
}
```